A university IT team runs a cURL job that looks up the names of its claude.ai projects for a faculty spending summary. The job sends one request per endpoint, and many projects come back unmatched.

One likely cause is paging. In the Claude Enterprise Analytics API, Get Chat Project Usage (for `claude_proj_` IDs) and Get Project Usage (for `chan_` IDs) both split their results into pages, so a single response may hold only part of the list. The job should work like this for each endpoint:

1. Send the request and read `next_page` from the response.
2. If `next_page` has a value, repeat the request with `page` set to it.
3. Stop once `next_page` is `null`.

The team could also switch tools, since the Anthropic SDK and the `ant` CLI can walk the pages automatically. Even with every page fetched, either endpoint can leave a project unnamed.